**A teammate says newer Claude models just ignore the old thinking budget, so we can bump the model first and tidy up later. True?**

No, they refuse the request. Claude 4.7 and later models, Claude Opus 5.6 among them, answer with a 400 error when `thinking.type` is `"enabled"`. That value selects extended thinking, the mode with a `budget_tokens` setting, so the thinking configuration has to change before or together with the model name.

In Python, this argument fails on those models:

```python
thinking={"type": "enabled", "budget_tokens": 10000},
```

Adaptive thinking replaces it, with an effort level controlling depth:

```python
thinking={"type": "adaptive"},
output_config={"effort": "high"},
```

Your teammate may have Claude Opus 4.6 and Claude Sonnet 4.6 in mind. Those still accept `"enabled"`, although it is deprecated there.